Order matters for compliance tooling on Claude Platform on AWS. First, someone switches on the Compliance API in the Claude Console. After that, AWS credentials can be used to read its Activity Feed and to work with the beta Safety Cases API. The person doing the first step needs the Admin role, and the role alone is not enough, since an IAM action is required as well: `UpdateComplianceSettings`.